# Decision guide: should prompt caching be your first Claude API cost lever?

Prompt caching stores a processed prompt prefix temporarily so that later calls can read it back cheaply. These questions help decide whether it fits an agent.

**Must output quality stay where it is?** If so, begin here. The Claude Cookbook's cost optimization guide (August 9, 2026) describes caching as the lever usually pulled first, because it is a strong saver in multi-turn conversations and does not trade away output quality.

**Will the prefix be sent more than once?** Caching charges up front and repays later. A write costs 1.25× the normal input rate for a five-minute cache or 2× for a one-hour cache. Reads cost only a fraction of the input rate, and that fraction depends on the model. A prefix that is written and never read costs more than an uncached one.

The guide's demo, run on an Opus model with a prefix of about 13K tokens, showed the shape of the trade. Call 1 cost $0.0822 cached against $0.0659 uncached, and call 2 cost $0.0088 against $0.0688. Over both calls the totals were $0.0910 and $0.1347, a 32% reduction.

**Is the prefix identical on every call?** The discounted read applies only when the prefix is unchanged. A system prompt that carries a timestamp or request ID needs that value moved into the user turn first.

**Auto caching or an explicit marker?** A breakpoint is the marker placed after the static prefix. For a growing conversation, the simplest choice is passing `cache_control={"type": "ephemeral"}` at the top level of `client.messages.create(...)` in the Python SDK, which gives one breakpoint that slides forward. To pin the breakpoint to a frozen system prompt, put the same `cache_control` value on that system text block.